Before moving her architecture firm to per-team Claude Code configurations, Primary Owner Sofia wants to see what one particular developer will end up with. He sits in two groups, and she would rather find a mistake now than after the change.

The Check effective settings tool serves this purpose. On Claude Enterprise plans, before an organization switches to group-based Claude Code settings, the tool shows what a member would receive. That preview is useful because each member gets the whole configuration of their highest-ranked group, configurations don't merge, and nothing changes until an Owner or Primary Owner makes the switch. Sofia starts in Claude Code managed settings, where setup begins, and uses Check effective settings to view the developer's result before she switches.